The Ontra MCP Server, which connects Claude and other AI tools to a user's Ontra data, is set up through an OAuth flow in which the user supplies their Ontra credentials. Ontra's Claude marketplace listing estimates the time required at about a minute and calls the flow "quick". That figure is the listing's own claim about the setup process for the Ontra plugin.